An agent at an insurer is helping a customer through a multi-step application by viewing the customer's browser. He notices that one field meant to be hidden from him is fully readable, and he reports it to the web team.

The customer support co-browsing guide in the partner-built Zoom plugin (anthropics/knowledge-work-plugins) treats "Agent sees sensitive data" as a common Zoom Cobrowse issue. Its fix is to verify that the `.pii-mask` class is applied to the sensitive fields. Any field carrying that class gets masked, meaning hidden from the agent, and the guide's settings name it as a selector:

```javascript
const settings = {
  piiMask: {
    maskType: "custom_input",
    maskCssSelectors: ".pii-mask, .sensitive, [data-private]",
    maskHTMLAttributes: "data-private=true"
  }
};
```

The web team inspects the exposed field's markup and adds the class if it is missing. The guide also advises using `.pii-mask` liberally.